**Ordering includes in a Zoom Windows SDK application file**

Order matters when including Zoom Windows SDK headers, so an app's main file benefits from a fixed sequence: Windows header, `<cstdint>` and standard library, SDK, third-party code such as `<json/json.h>`, then local headers. Within the SDK group the sequence runs `zoom_sdk.h`, `auth_service_interface.h`, `meeting_service_interface.h`, the recording, audio and participants interfaces, and finally the two `rawdata/` headers. The Zoom plugin in Anthropic's knowledge-work-plugins repository presents this as its `main.cpp` include template, whose SDK group reads:

```cpp
#include <zoom_sdk.h>
#include <auth_service_interface.h>
#include <meeting_service_interface.h>
#include <meeting_service_components/meeting_recording_interface.h>
#include <meeting_service_components/meeting_audio_interface.h>  // BEFORE participants!
#include <meeting_service_components/meeting_participants_ctrl_interface.h>
#include <rawdata/zoom_rawdata_api.h>
#include <rawdata/rawdata_renderer_interface.h>
```